An owner with no connected tools who prefers uploading a file to typing figures can be pointed to `cash-flow-snapshot` or `report-builder`, two skills in Anthropic's small-business plugin that each accept a CSV export. The referral comes with a plain warning that the result will be only a partial picture. This handoff is written into their sibling skill, business-pulse, as the alternative to supplying numbers by hand.